Tracing a security issue from a client app into the backend it works with becomes possible when both repositories are scanned as one group. Keeping ownership of each finding clear calls for drawing those groups along service or team lines, so reviewers are not sorting through other people's results. In Claude Security (beta, Claude Enterprise), the group is a Project, which fits as many as eight repositories from GitHub or other Git providers.